Hiro prefers the keyboard. While Claude was waiting for his approval in the Office side panel, he tapped Enter before moving to any button, then clicked his answer with the mouse. He asked a colleague whether those actions are recorded.

They are, as fixed values. Claude for M365 sends Anthropic a metric that counts answered permission prompts. It says which of three routes the answer took: a mouse, finger, or pen; a key pressed on one of the prompt's buttons; or a key pressed elsewhere in the pane. It also says whether the Enter key was pressed while the prompt was open and no control in the pane had the keyboard's focus.

The prompt's text is never part of it. No other metric carries how a prompt was answered or whether Enter was pressed, and usage events don't carry these details either.